**`session_notice` deliveries**

`session_notice` is a `delivery` type in the Claude Compliance API's remote session messages response. It marks a notice that came from another remote session or from the server. Besides `type`, the object has two fields. `notice_class` says what kind of notice it is, for example `session_message`, and can be null. `sender_session_id` holds the sending remote session's identifier, which is prefixed `cse_`. That identifier is null when the server recorded no sender, or when the recorded sender is not a session identifier.